**Q: Linear project `state` versus `status`: which one should I query, and what values come back?**

Query `status`. The old string `state` field on the `Project` type is deprecated in the Linear GraphQL API, as the linear-api skill reference in Anthropic's claude-tag-plugins repository notes. Unlike that plain string, `status` is an object with a `name` and a `type`:

```graphql
{ project(id: "<project id>") { name status { name type } health } }
```

The `status.type` value is one of `backlog`, `planned`, `started`, `paused`, `completed` or `canceled`. A project also has a separate field, `health`, with three possible values: `onTrack`, `atRisk` and `offTrack`.